The no-PHI record used for Enterprise Frontier Safeguards (EFS, a Claude Platform beta) states that an organization doesn't process protected health information (PHI). It must stay off the current organization of any company that has both a Business Associate Agreement (BAA) and Legacy Zero Data Retention (ZDR), since PHI might already be there. Such a company avoids three actions: answering **No** to that organization's PHI question, linking it from another organization, and requesting the record.